In the first 30 days after an acquisition closes, the priorities are to align and retain management (employment agreements signed, compensation set), capture quick wins like pricing and obvious cost cuts, assess operations in detail function by function, plan how to communicate with customers, and stand up reporting along with dashboards of key performance indicators. These Days 1-30 tasks form the "Stabilize & Assess" phase of the 100-day plan in value-creation-plan, a private equity skill in Anthropic's anthropics/financial-services repository.